**Building a UI that shows MCP tool output from Claude. How can I tell whether a call errored, and what kinds of content must I render?**

Read the `mcp_tool_result` block that the MCP connector (beta) puts in the Messages API response. Its `is_error` flag is `false` in this successful call:

```json
{
  "type": "mcp_tool_result",
  "tool_use_id": "mcptoolu_014Q35RayjACSWkSj4X2yov1",
  "is_error": false,
  "content": [{ "type": "text", "text": "Hello" }]
}
```

The `content` field is an array, so loop over it and check each item's `type`. It holds `text` blocks and, when you get images from MCP tools, `image` blocks as well. Images require the `mcp-client-2026-11-21` beta header, and the API leaves some out even then. On `mcp-client-2026-09-15` or `mcp-client-2025-11-20`, images from tools are not supported.